A front-end designer often finds a picture easier to share than a long written description. She wonders whether any coding assistant can accept something visual rather than typed words alone.

Windsurf added that kind of input after it launched. According to Anthropic's case study, Windsurf has continued since launch to enhance its platform and Cascade, its AI coding agent, with more of Claude's capabilities. The examples it gives are taking image inputs and using Claude's multimodal features, multimodal meaning able to work with more than one kind of input, such as images as well as text. These additions build on Claude's role in Windsurf, where it powers the company's AI-native IDE (Integrated Development Environment) and some of Cascade's reasoning and planning.